**Q:** Why does Claude Code's ultrareview care about my GitHub account? The repo is right here on my laptop, yet it says that none is connected.

**A:** The message appears because ultrareview clones the repository in the cloud, and it makes that clone with the GitHub account connected to your Claude account. When no GitHub account is connected, Claude Code reports:

```
Ultrareview clones <owner>/<repo> in the cloud with the GitHub account connected to your Claude account, and none is connected
```

The `<owner>/<repo>` part names the repository that it meant to clone. What's missing is the link between a GitHub account and your Claude account, so that connection is what the cloud clone needs.